# How to receive Zoom Team Chat webhooks on a development machine

These steps follow the Team Chat webhook guide in the Zoom plugin, a partner-built plugin in Anthropic's knowledge-work-plugins repository. Webhooks are the POST requests that Zoom sends to a chatbot's Bot Endpoint URL.

**1. Keep the secret token out of the code.** Read it from the environment as `process.env.ZOOM_VERIFICATION_TOKEN`. The guide marks a hardcoded secret as bad practice.

**2. Check signatures before anything else.** An endpoint without verification is vulnerable to fake webhooks, so the route calls this function before it handles an event:

```javascript
const crypto = require('crypto');

function verifyZoomWebhookSignature(req) {
  const signature = req.headers['x-zm-signature'];
  const timestamp = req.headers['x-zm-request-timestamp'];
  const secretToken = process.env.ZOOM_VERIFICATION_TOKEN;

  if (!signature || !timestamp) {
    throw new Error('Missing signature headers');
  }

  const message = `v0:${timestamp}:${JSON.stringify(req.body)}`;
  const expectedSignature = crypto
    .createHmac('sha256', secretToken)
    .update(message)
    .digest('hex');

  if (signature !== `v0=${expectedSignature}`) {
    throw new Error('Invalid webhook signature');
  }
  return true;
}
```

**3. Expose the local server with ngrok.** Install the tool and point it at port 4000:

```bash
npm install -g ngrok
ngrok http 4000
```

**4. Register the address.** Copy the HTTPS URL that ngrok provides, with the `/webhook` path, into Zoom Marketplace. The guide's example is `https://abc123.ngrok.io/webhook`.

**5. Handle the installation.** Adding the bot to an account fires `bot_installed`, whose payload contains `accountId`, `userId` and `timestamp`. The handler can initialize bot state, for instance in a database, or send a welcome message before it acknowledges the event:

```javascript
async function handleBotInstalled(payload, res) {
  console.log('Bot installed for account:', payload.accountId);
  return res.status(200).json({ success: true });
}
```